**Q: I thought any message sent while Claude is busy just waits until the turn is over. Is that how the TypeScript Agent SDK works?**

Not by default. Timing depends on the `priority` field of `SDKUserMessage`, which accepts `"now"`, `"next"` or `"later"`. If you omit it, or set `'next'`, Claude reads the message within the current turn once the tool calls it's running have finished. Should the turn end before that happens, your message begins the following turn.

The waiting behavior you describe is `'later'`: Claude Code keeps the message until the turn finishes and then sends it as a new turn. The third value, `'now'`, either interrupts the turn or moves ongoing work to the background, depending on the message's `origin` and `uuid` and the Claude Code version.